**Q: I heard Capitec reworked its core systems before letting AI near them. True?**

Yes. Andrew Baker, Group CIO at the South African bank Capitec, put it this way in Anthropic's customer story: "We engineered all of Capitec's backbone to be AI tolerant." The story says the bank made its backbone safe for AI before building anything with AI. Its rebuild on Amazon Web Services had already separated the systems that write data from those that read it. At the time of the story, no model could reach a system that writes data. Claude queried read replicas instead, through a proxy that Capitec built and open-sourced to estimate each query's cost and reject anything too expensive.